An agent built with Claude can create its own inputs based on a user's query, and it can ask for more input when it needs it. In this pattern Claude holds a set of basic tools and plans how to use them. A workflow, which is a predefined series of calls to Claude, differs here: the exact inputs to the flow must be known.